Tight points, none left out, a short summary, and a body as long as the material requires: that is the shape of document a developer can request from Claude Opus 5.6 when its writing is too terse. The request also tells the model to set itself no "word, page or item target" and gives a reason, namely that the reader "uses it as the full record and will not re-read the sources." These instructions make up Anthropic's full-detail system prompt text, which raises response length and cost and is therefore not a default addition.